**Q: When a presenter pauses their screen share in the Zoom Video SDK for Windows, I should unsubscribe just as I do on stop, shouldn't I?**

No. In the Canvas API example from the Windows Video SDK guide of the Zoom plugin, a partner-built Claude plugin in Anthropic's knowledge-work-plugins repository, the subscription remains active during a pause. The app may show a "Paused" overlay. The Canvas API is the approach in which the SDK renders the share to your window. The example subscribes on start or resume and unsubscribes only on stop, using its own helper methods `SubscribeToShare` and `UnsubscribeFromShare`:

```cpp
switch (status) {
    case ZoomVideoSDKShareStatus_Start:
    case ZoomVideoSDKShareStatus_Resume:
        SubscribeToShare(pShareAction, userName);
        break;
        
    case ZoomVideoSDKShareStatus_Pause:
        // The subscription remains active
        break;
        
    case ZoomVideoSDKShareStatus_Stop:
        UnsubscribeFromShare(pShareAction, userName);
        break;
}
```